For the Claude Platform `ant` CLI, Workload Identity Federation (WIF) is the authentication option intended for non-interactive workloads: CI, servers and containers. It stands in contrast to `ant auth login`, a browser-based OAuth sign-in meant for local development and scripting on a developer's own machine. `ant auth status` reports federation as the selected credential source when the CLI picks it.

```bash
ant auth status
```